**The `/contact_center/analytics/historical/` legacy reports**

`/contact_center/analytics/historical/` is the prefix of four GET endpoints in the "Reports(Legacy Reports)" tag of the Zoom Contact Center API. In the order shown below, they list historical detail reports, queue reports, agent reports by queue, and a queue's agents reports. The partner-built Zoom plugin in anthropics/knowledge-work-plugins gives these paths and operation IDs:

```
GET /contact_center/analytics/historical/details/metrics                  listHistoricalDetailMetric
GET /contact_center/analytics/historical/queues/metrics                   listHistoricalQueueMetric
GET /contact_center/analytics/historical/queues/agents/metrics            listQueueAgentsMetrics
GET /contact_center/analytics/historical/queues/{queueId}/agents/metrics  listQueueAgentMetric
```